# Missing values in the supplier-bid contract of claude-for-manufacturing

Anthropic's claude-for-manufacturing plugin, published in the claude-plugins-official repository, defines handoff contracts: files that fix the shape of data one skill emits and another consumes. The supplier-bid contract covers two records, the supplier bid (one per supplier response) and the selection record (one per sourcing event, written when the buyer says which bid they chose). It also spells out how missing data is handled by two consumers. One is the bid comparison at step 12 of the `supplier-quote-request` skill. The other is the outside-processing line in the `quote-build` skill.

Several of its rules follow one principle: a value the supplier did not supply stays absent, and no default replaces it.

The price rule shows this most directly. A break is a quoted quantity with its price. When `breaks[].unit_price` is null, the comparison cell reads *not quoted per unit*, and the supplier's wording from `as_quoted` appears beside it. The bid receives no rank at that break, and the price never displays as 0.

Silence on quality terms is treated the same way. A bid carrying `quality_clause_acceptance: not_stated` appears as *not stated* and never as accepted. If a recommendation relies on that bid, the recommendation says so.

An entire bid can also be absent. A supplier that has sent nothing keeps its row, which reads *no response* and gives the due date and the number of days past it. The comparison never labels that supplier "declined" and never removes the row.

Older records fall under the principle as well. When `quote-build` meets a record with an older `contract_version`, it reads the fields it knows and treats the remaining ones as absent, as the contracts README directs.